To get running totals for an investment club newsletter, Margit adds quarterly sales together in a spreadsheet. She wonders whether an automated extraction would capture only the latest three months.

The Claude Cookbook recipe "Using Haiku as a sub-agent" shows both views coming from a single call per PDF. It uses Python and the Claude API to send each Apple earnings PDF as page images to Claude Haiku 5.5. In the sample output, these sub-agent calls extracted cumulative figures as well as the quarter itself. The Q4 report added full fiscal year 2023 versus 2022 tables, with total net sales of $383,285 million against $394,328 million. The Q3 report added nine-month year-to-date tables, with $293,787 million against $304,182 million. Margit should read the period labels, such as "FY 2023" or "9M FY2023", to keep cumulative and quarterly numbers apart.